Smaller overruns and smaller runs are separate goals when you cut the cost of dynamic workflows (beta) on a self-hosted Claude Managed Agents server. A session budget is overshot by less when fewer agents work at the same time, so reduce `workflows.max_live_threads_per_run` for each new run and `workflows.max_live_threads` for all of a session's runs. A run is smaller when it can start fewer agents, which `workflows.max_agents_per_run` controls for each new run. All three go in the settings file, and the edit must then be applied.